A logging pipeline that recorded thinking text from Claude Haiku 4.5 finds none to record after a switch to Claude Haiku 5.5. Nothing is broken: the newer model leaves thinking text out of its responses by default. What the pipeline can ask for is a summarized form of the thinking, and it does so by setting the Claude API's `thinking.display` option to `"summarized"`.